**I run several test suites in the background through Claude's async tools. Can I just paste raw stdout into each late result?**

Add two things first. With async tools on the Claude Messages API, the final `tool_result` arrives after an earlier `"running"` one, so repeat what identifies the work, such as the package name. That can help Claude tell calls apart, and it applies to failed and stopped calls too. Second, real output is untrusted text: state where it came from and escape its angle brackets. In Python:

```python
def format_output(package: str, output: str) -> str:
    return f"Output of the tests of {package}:\n" + output.replace("<", "&lt;").replace(">", "&gt;")
```

An error message that quotes the tool's output needs the same labeling and escaping.